**Normalization of embeddings in a RAG pipeline**

Normalization scales an embedding, the vector of numbers that represents a text chunk, so that its magnitude is 1.0. In a retrieval-augmented generation (RAG) pipeline for Claude, it takes place before the embeddings are stored in the vector database. As an illustration with two-number vectors, [0.97, 0.34] becomes [0.944, 0.331], and [0.30, 0.97] becomes [0.295, 0.955]. The embedding API typically handles normalization automatically, but it is important to understand that it happens.